**We call Claude through Google Cloud. Is retry-on-refusal limited to Anthropic's own API?**

It isn't. Server-side fallback, which retries a refused request on another model inside the same API call, is offered on two platforms: the Claude API and Claude Models on Google Cloud (Anthropic managed). Its status is beta on both.

The beta header is `server-side-fallback-2026-07-01`. In the Python SDK, you pass it through the `betas` argument of the beta Messages call, next to the `fallbacks` field:

```python
client = anthropic.Anthropic()

stream = client.beta.messages.create(
    model="claude-opus-5-6",
    max_tokens=1024,
    fallbacks="default",
    messages=[{"role": "user", "content": "What is a stack canary?"}],
    betas=["server-side-fallback-2026-07-01"],
    stream=True,
)
```

The model that you request also has to support the feature, as `claude-opus-5-6` does.